Sometimes a well-tested prompt still yields legal summaries that fall short of what a practice expects. One advanced response is to train Claude itself, using a dataset that you assemble to match your legal summarization requirements, so that the model adjusts to the work you actually do. This technique is known as fine-tuning. Check your platform before choosing it, since it currently exists only through Amazon Bedrock.